# Configuration review: plugin controls in a third-party Claude Desktop deployment

An administrator of a third-party (3P) Claude Desktop deployment submitted three changes to the managed configuration. The reviewer's comments follow.

**Change 1**

```
userPluginMarketplacesEnabled: false
```

The author described this as "stops users from adding marketplaces." That was the whole effect before v2.16120.0 (2026-09-29). That release extended `false` so that marketplaces the organization did not provision are hidden, installs and updates from them are refused, and Code and Cowork sessions are told not to load their plugins. Users with plugins from such marketplaces need notice before this ships.

**Change 2: one server matches both `allowedPluginMcpServers` and `deniedPluginMcpServers`**

The deny entry wins. `deniedPluginMcpServers`, added in v2.16120.0, holds URL patterns for remote servers that plugins may not connect in Cowork, Chat and Code sessions. A match stays blocked even when the allow list admits it. In Code sessions it also catches matching servers from Claude Code's configuration files, so check that no developer relies on this one. An unset or empty list blocks nothing.

**Change 3: a `credentialHelper` for a `url` marketplace in `allowedPluginMarketplaces`**

The helper prints this output, with an illustrative header name:

```json
{"X-Marketplace-Key": "example-value"}
```

Approved for computers on v2.9939.2 (2026-09-24) or later. That release let the helper print a JSON object of HTTP headers, the same form that a managed MCP server's `headersHelper` prints. The headers go out on every request to that marketplace. The earlier token and credential-line forms remained valid, so other helpers need no rewrite.